An admin page for a museum's audio-guide system needs a small table showing every revision of the Claude agent that drafts exhibit scripts, with a date beside each. The developer has been maintaining that table by hand. Claude Managed Agents creates a new version whenever an update changes an agent, and the PHP SDK can list all of them:

```php
foreach ($client->beta->agents->versions->list($agent->id)->pagingEachItem() as $version) {
    echo "Version {$version->version}: {$version->updatedAt->format(DateTimeInterface::ATOM)}\n";
}
```

`versions->list()` takes the agent's ID, and `pagingEachItem()` lets one `foreach` walk through the items. Every item supplies the two columns that the table needs. The `version` property identifies the revision, and `updatedAt` is a date-time that `->format(DateTimeInterface::ATOM)` turns into a string. With this loop behind the admin page, the hand-kept table can go.